**Q: A colleague told me Claude writes most of Anthropic's code these days. Is that actually true, or just something people repeat?**

Your colleague's claim matches what Anthropic engineer-facing writing has reported. In a September 14, 2026 article on scaling continuous integration (CI) at Anthropic, Sachin Malhotra wrote that Claude authored 80% of the code that Anthropic engineers shipped. He also reported that those engineers on average shipped 8x as much code per quarter as they did from 2021-2025. Claude's part went beyond authorship: according to Malhotra, it played a large role in reviewing and approving pull requests (PRs) as well. He argued that writing code is no longer the constraint, and that once PR review speeds up, CI starts to feel the pressure.